**Memory stores in self-hosted sandboxes: API, status, header**

Memory stores in self-hosted sandboxes let your own worker download a session's memory stores into the sandbox and sync the agent's changes back. Availability:

- **API:** Managed Agents, on the Claude API
- **Status:** beta, on every model
- **Required beta header:** `managed-agents-2026-04-01`

Beta headers give access to experimental features and new model capabilities before these become part of the standard API.